An editor steps out for lunch while Claude works on a manuscript task. On returning, she sees that Claude arranged its own later check without asking her, picked the work up again, and is now stopped at a prompt. She wonders why the first step needed no consent while the second does.

This is how reminders behave in Claude Desktop on third-party (3P), which offers them in Claude tab tasks from version 20.12914.0. A reminder is sent into the same task at a set time so that Claude goes on working there. Claude sets a reminder without asking the user. The reminder doesn't widen what Claude may do, though: the work that follows runs in the task's permission mode, and its approval prompts wait for the user.

The editor answers the waiting prompt as she would at any other point in the task.